**Keeping user-defined MCP servers out of a remote session**

A user may add Model Context Protocol (MCP) servers to Claude Code's configuration on an SSH host. When Claude Desktop opens a remote session there, an organization can keep those servers from loading, while its own managed servers are reached from the device. The key responsible is `managedMcpServers`, which Claude Desktop passes to the host as a Claude Code managed setting.